Turning a PDF page 90 degrees clockwise in Python involves three steps: change the page object, hand it to a writer, and save the writer to a new file.

```python
from pypdf import PdfReader, PdfWriter

reader = PdfReader("input.pdf")
writer = PdfWriter()

page = reader.pages[0]
page.rotate(90)
writer.add_page(page)

with open("rotated.pdf", "wb") as output:
    writer.write(output)
```

The writer is pypdf's `PdfWriter`, which receives the page through `add_page`. The call that does the turning is `page.rotate(90)`, which the `pdf` skill in Anthropic's anthropics/skills GitHub repository annotates as a clockwise rotation.